A vendor sells a tool that writes lengthy equipment manuals, and each customer runs it against a different cloud. One is on AWS, another on Google Cloud, a third on Microsoft's platform. The vendor wants cut-off manuals to continue in a later request and needs to know where that can be offered.

Resumable Messages, which pauses a long Claude response and continues it with a resumption token, is available in beta on these platforms:

- Claude API
- Amazon Bedrock (not in AWS GovCloud)
- Amazon Bedrock (bedrock-runtime), through InvokeModel only, not Converse, and not in AWS GovCloud
- Claude Platform on AWS
- Claude Models on Google Cloud (Anthropic managed)
- Claude Models on Google Cloud (Google managed)
- Microsoft Foundry

All three customers' clouds therefore appear on the list, with beta status in every case. On a cloud platform, the requests use that platform's credentials.